A contractor left a home-brewing app's agent with two Claude secrets and no notes on whose accounts they came from. Moving Claude API calls out of a Claude Managed Agents (beta) `limited` cloud sandbox requires each owner's organization ID, and the lookup depends on the kind of secret.

The first secret goes to a `/v1/claude_code/routines/` URL, which makes it a Claude Code routine token. It belongs to the claude.ai organization that owns the routine. Switch to that organization and read the **Organization ID** in claude.ai > Settings > Account, or ask the routine's owner. Don't send a test request, because a valid one starts a run.

The second is an ordinary API key. For this or any other key, call the Claude API from outside the sandbox and read the `anthropic-organization-id` response header, which holds the owner's ID.